# Administrator Briefing: Claude Code 2.1.332

This briefing covers five changes in Claude Code 2.1.332 for people who manage gateways, proxies, settings files and automated sessions.

**Gateway model list.** In the Claude apps gateway's built-in list, Sonnet 5.5 took the place of Sonnet 4.5 as the second model. Where a policy allows no Opus 4.6, Claude Desktop starts on Sonnet 5.5.

**Network intermediaries.** Two failures behind a proxy or gateway were addressed. When a compressed response is cut or damaged, the turn ends in plain words, where it used to show raw "ZlibError fetching" text. Recovery also improved for long conversations that hit a request size limit, a case in which every message and `/compact` failed with a 413.

**Mixed versions.** A new hook event, `PreSkillShellCommand`, can refuse the inline shell commands of a skill or command while it loads. Check installed versions before adding it to a settings file, because naming it there opens a dialog at start on 2.1.331 and older.

**Permission rules.** The `/permissions` command began rejecting any rule that would be skipped at the next start, and it displays the reason. An example is `rm -rf` entered with no tool name.

**Automated sessions.** Messages sent in the middle of a turn through the SDK or `claude -p` were changed to count as the user's. The change applies where feature flags aren't fetched, as on clouds or with telemetry off, and from Opus 4.8 on. Text that is only being relayed should be marked:

```
isSynthetic: true
```